A storage engineer exposes her company's document tree through a Model Context Protocol (MCP) server. She keeps making private decisions about how folders and files map onto MCP Resources, and she suspects other teams decide differently. She would like to find where that mapping is being worked out in common.

The MCP Filesystems working group has this focus: aligning MCP Resources with general filesystem semantics. Three people lead it, Sambhav Kothari, Ola Hungerford, and Daniel Temesgen, and its Discord channel is `#filesystems-wg`. Filesystems is separate from the File Uploads working group, which deals with declaring file inputs so hosts can offer native file pickers. For her question about how Resources line up with filesystem behavior, Filesystems is the matching group.